# True or false: five beliefs about strict tool calls

Strict tool use on Claude Platform means adding `strict: true` to a tool definition so that Claude's inputs follow the tool's JSON Schema. Test these statements against how the Claude API behaves.

**1. "In a stream, the `tool_use` block opens before any input exists."**
False. For a strict tool, the block begins once its first input is ready.

**2. "An unfinished streamed call always ends in `schema_enforcement_failed`."**
False. That stop reason is one of three possible endings. The stream can also finish with an early stop, `max_tokens` for example, or with an `error` event. A handler that watches for only one ending misses the other two.

**3. "A strict server tool won't run on a call that breaks its schema."**
True, with one exception. Strict server tools execute only when the call matches, but code execution doesn't follow that rule.

**4. "Inference hooks make no difference after a mismatched call."**
False. A mismatched call is one that doesn't fit its schema or that names a client tool missing from the request. In a request governed by Inference hooks, such a call can end the response with `schema_enforcement_failed`, and server tools or MCP tools don't run. Discard that response without executing its calls.

**5. "The stop reason matters even with strict mode on."**
True. The guarantees of a schema-conforming `input` and a valid tool `name` apply when the stop reason is `tool_use`. For streamed responses, run calls only when the stream also ends with `message_stop`.